Google Cloud BigQuery has a listing in the Claude marketplace on claude.com, found at claude.com/marketplace/plugins/bigquery-connector. It is offered as an integration that can be added to Claude, and the page carries an "Add to Claude" link for that purpose. The tagline shown on the listing reads "BigQuery: Advanced analytical insights for agents."